A controls engineer has seen overnight jobs hang on a prompt, double-post results, or crash on a missing file. Before trusting another one, she wants to know what "safe to leave alone" is supposed to mean.

The `morning-plant-pulse` skill in Anthropic's Claude for Manufacturing plugin defines "safe to run unattended" as three properties, and calls each a real constraint.

First, it asks nobody anything, because no one is there at 4am to answer. Second, it is idempotent: re-running the same production day overwrites that day's record and updates the same dashboard. Third, it reports gaps rather than failing on them, so a missing export still yields a completed run with the gap stated at the top.

Those three match the engineer's three bad experiences. The plugin itself is a reference implementation, provided as is and not actively maintained.